**Headers of Update Service Account (Claude API, beta)**

The Update Service Account endpoint, `POST /v1/organizations/service_accounts/{service_account_id}`, edits a service account (a named non-human identity in an organization) and lists two optional headers. `anthropic-version` is a string, and `anthropic-beta` is an array of AnthropicBeta values. A curl call can pass the version header like this:

```bash
-H 'anthropic-version: 2026-10-21'
```

Separately, the request must authenticate with an OAuth access token that has the `org:admin` scope.